Could a cheaper Claude model take over the routine parts of a job? The lead engineer on an e-commerce platform's refactoring agent has sketched that idea on a whiteboard and wants to see how two models are usually paired.

Anthropic's webinar "Building on the Claude Platform" walks through the advisor and orchestrator patterns, the two shapes in which Anthropic measured a second model. It is at www.anthropic.com/webinars/building-on-the-claude-platform-claude-fable-5-and-model-orchestration-patterns.

Her sketch matches the orchestrator, where one model delegates work to subagents. On 134 repository coding tasks on Claude Managed Agents (October 21 to 23, 2026), Claude Opus 5.5 at `medium` effort with Claude Haiku 5.5 subagents and no added prompt cost 30% less than Claude Opus 5.5 alone at `medium` and passed 3.3 percentage points fewer attempts. Multimodel architectures are tradeoffs, and they are narrower levers than prompt caching, which was usually the largest.